**`/feedback` reports and compacted conversations**

`/feedback` is the Claude Code command for submitting reports. Version 2.1.149 (May 22, 2026) improved those reports so that they included the conversation that happened before context compaction. The purpose was to make issues from earlier in long sessions easier to triage.